**Q: We have no master list of open cases and haven't assigned next term's students. I figure Claude's `/semester-handoff` will infer the list and pick new owners itself. Correct?**

No on both counts. In Step 1 of the `/semester-handoff` workflow in Anthropic's legal-clinic plugin, the skill pulls active cases from intake records, the case_ids in `deadlines.yaml` and the client-comms folders. If the clinic keeps no central active-case list, the skill tells Claude to request a list of active cases: "Ask for it. Don't guess." For ownership, it checks who currently owns each case and whether that student is staying or leaving, then maps the outgoing owner to the incoming one. When the incoming owner is unknown, the case is marked "TBD — professor to assign".